A freelancer writing a newsletter tool for a client sets the client's Google Cloud project and workspace in his shell, but the `ant` CLI authenticates with a credential left over from another job.

Leftover Anthropic credentials interfere when `ant` is meant to use Claude Models on Google Cloud (Anthropic managed), the Claude API run by Anthropic and reached through a Google Cloud project. If one is set, the CLI can use it instead of the Google Cloud settings, or it can stop with an error. Before running `ant`, he makes sure no API key or authentication token is set, no configuration profile is named by `--profile` or `ANTHROPIC_PROFILE`, and none of Anthropic's five federation variables is set. The profile and federation variables can be cleared like this:

```bash
unset ANTHROPIC_PROFILE ANTHROPIC_FEDERATION_RULE_ID \
  ANTHROPIC_ORGANIZATION_ID ANTHROPIC_SERVICE_ACCOUNT_ID \
  ANTHROPIC_IDENTITY_TOKEN ANTHROPIC_IDENTITY_TOKEN_FILE
```

The token then comes from Application Default Credentials.